Claude Fable 5.2 shows that upgrading to a newer Claude model does not guarantee a saving. On a coding benchmark, Claude Fable 5.2 at its default effort cost more per solved task than Claude Fable 5.1. On one research benchmark it cost less per task but scored lower. A Claude API team considering an upgrade for cost reasons should measure it on its own workload, reading cost and quality together, before assuming the newer model saves money.